A data analyst wired her team's Zoom chatbot to a language model, and now Zoom's requests time out while the server waits for an answer. The requests are webhooks, the POSTs that Zoom sends to the bot's endpoint when events occur.

According to the Team Chat webhook guide in the Zoom plugin for Claude, webhook timeouts are caused by a slow response, since Zoom expects a 200 response within 3 seconds. The fix is to return 200 immediately and process the event asynchronously:

```javascript
app.post('/webhook', (req, res) => {
  verifyZoomWebhookSignature(req);
  
  // Respond immediately
  res.status(200).json({ success: true });
  
  // Process asynchronously
  processWebhookAsync(req.body);
});
```

The handler still verifies the signature first. The guide marks the opposite order, awaiting a slow LLM call before sending the 200, as bad because it may time out. The analyst moves her model call into the asynchronous step.